**No Secret named `cma-onprem-keys`?**

*Self-hosted Claude Managed Agents, Kubernetes, `earlierNames: true`. My script finds `cma-onprem-db` and `cma-onprem-upstream` but not this one.*

Look for `cma-onprem-server`. That is the earlier name of the Secret holding the server API key and the encryption key, which documented commands call `cma-server-keys`. Your script derived `cma-onprem-keys` by changing the prefix, which works for the database password Secret and the inference provider's credential Secret but not here, because the suffix differs too. Hard-code this mapping: `cma-server-keys` becomes `cma-onprem-server`. It applies to deployments first installed at release 0.15.0 or earlier that set `earlierNames: true` in the server values file, and it stays that way through every upgrade.